Eighteen Claude models can have their inference geography controlled on the first-party Claude API, whether the work goes through the Messages API or Managed Agents. They are Haiku 5.5; Sonnet 4.6, Sonnet 5, Sonnet 5.5 and Sonnet 5.6; Opus 4.6, Opus 4.7, Opus 4.8, Opus 5, Opus 5.5 and Opus 5.6; Fable 5, Fable 5.1 and Fable 5.2; and Mythos 5, Mythos 5.1, Mythos 5.2 and Mythos Preview. The feature that these models support is data residency, and the parameter is `inference_geo`.